**Procurement wants to know which terms govern Enterprise Frontier Safeguards, and whether it's generally available. What do I tell them?**

Tell them it is in beta. Enterprise Frontier Safeguards (EFS), the Anthropic offering that keeps stored Claude prompts and responses in your organization's own cloud account, is available under the agreement your organization has with Anthropic. Examples of such terms are:

* the Internal use only terms
* the Commercial Terms of Service, at https://www.anthropic.com/legal/commercial-terms
* the Service Specific Terms, at https://www.anthropic.com/legal/service-specific-terms

If procurement is also reviewing the Cyber Verification Program, treat it as a separate item. EFS doesn't enroll you in that program, which needs its own application and has its own data retention rules.